The `/returns` command, part of the private-equity plugin in Anthropic's anthropics/financial-services repository on GitHub, gives Claude a two-part instruction: load the skill named `returns-analysis`, then model private equity (PE) returns with sensitivity analysis. That sensitivity runs across four dimensions, namely entry multiple, leverage, exit multiple and growth scenarios. In `commands/returns.md`, the instruction is worded as follows:

```
Load the `returns-analysis` skill and model PE returns with sensitivity across entry multiple, leverage, exit multiple, and growth scenarios.
```